Claude Opus and Claude Fable together account for eight of the models that can run a dream in Claude Managed Agents. The Opus versions are Claude Opus 5.6, 5.5, 5, 4.8 and 4.7. The Fable versions are Claude Fable 5.2, 5.1 and 5. A dream, available in research preview on the Claude API, is an asynchronous job that reorganizes an agent's memory store with the help of past session transcripts. Some Sonnet and Haiku models are supported as well.